LG CNS tested multiple models before choosing Claude for its modernization work. It began from the position that public benchmarks are useful only as a reference point. The criterion that mattered most was task completion, meaning whether a model finishes what it was asked to do. The team evaluated planning capability, to-do sequencing and tool-calling behavior, and it checked whether a model that hit an error could find an alternative path or stalled.